A report of `compaction_summary` with kind `blocks_replaced` means a Claude API harness put a shorter summary in the place of older turns and left the tail intact, breaking preserved thinking for the tail's `thinking` blocks. The `tail_kept` fixes apply: send `drop_block` from the compaction onward or strip that thinking as a recorded decision, never mid tool round. Two further routes exist. Simple compaction replays nothing older than the summary, and on-demand compaction is available under the `compact-2026-09-04` beta.